A mobile developer's translation helper gets everything it needs in each request: the strings and the target language. It still starts with the team's long CLAUDE.md notes on build steps and coding style, which have nothing to do with translating.

Setting `omitClaudeMd` to `true` fits this helper. It is a boolean field of `AgentDefinition`, the subagent configuration type, and requires TypeScript Agent SDK v0.3.271 or later. It leaves the user, project and local CLAUDE.md files out of the agent's initial context, and is meant for agents that take everything they need from the Agent tool prompt.

```typescript
const translator: AgentDefinition = {
  description: "Use to translate UI strings",
  prompt: "You translate the strings you are given.",
  omitClaudeMd: true
};
```

Two limits apply. Managed policy files still load, and the field is ignored when the agent runs as the main thread agent.